Catching edge cases at the design stage, before development exposed them, saved Anthropic's Product Design team hours of later debugging and raised the quality of its initial designs, Anthropic reported on July 24, 2025. The team got there by mapping error states, logic flows and system statuses. It did the mapping with Claude Code, a use that Anthropic called unexpected.